A parcel-tracking agent calls a lookup tool, then sends the result back. Its loop, carried over from older code, puts Claude's previous reply first and the tool output second. That request now returns an error.

The agent uses message threads, a Claude API beta (header `message-threads-2026-08-12`) where the server already holds the conversation, including Claude's last response. A continue request carries only new messages. These usually begin with a `user` message containing either the next user turn or the `tool_result` blocks that answer a `tool_use` in the previous response. A continue request that starts with the previous response returns an error.

The API doesn't compare incoming messages with those it already has, so repetition isn't filtered out. A resent message can appear twice in the conversation or cause an error. The loop should keep Claude's reply in its local history and send just the `tool_result` message.